An unobtainable dynamic workflow is a normal outcome in Claude Managed Agents (beta), where the plan an agent wrote for a run can be read only by asking the agent to print it. Typical cases: the session has had no run yet, a run is still open, the session is archived, the agent no longer has the workflow, or the printed phase names differ from those in `workflow_run.created`. The user may also decline the paid turn. In each case, state that the workflow is missing and rely on the run's events and threads.